**`claude auto-mode reset`**

`claude auto-mode reset` restores Claude Code's default auto mode configuration. It does so by removing the `autoMode` section from your user settings file, and it prompts for confirmation before writing. Passing `-y` or `--yes` skips the prompt. The reset has a limit: rules that come from managed settings or from the `--settings` flag still apply afterward. Claude Code v2.1.212 or later is required.

```bash
claude auto-mode reset --yes
```